**Mantle speaks the Anthropic API natively, so switching from regular Bedrock should get us web search in Claude Desktop, right?**

Switching won't get you that. Server-side Web Search is not supported in Claude Desktop on 3P (third-party inference) with the Amazon Bedrock Mantle provider. The standard Amazon Bedrock provider has the same limitation, so the two are equal on this point.

You're right that Mantle is Amazon Bedrock's Anthropic-native API surface and speaks the Anthropic Messages API directly. It also differs in authenticating with a bearer token rather than the AWS SigV4 credential chain. Neither difference adds server-side Web Search.